Other project and secret IAM bindings are never clobbered by the Terraform example for Claude Gateway on Cloud Run (anthropics/claude-code), because it defines IAM through non-authoritative `_member` resources. APIs likewise stay enabled when the config is torn down, owing to `disable_on_destroy = false`. Both settings belong to the example's guard rails, whose stated aim is to make accidental deletion difficult while keeping teardown of a greenfield deployment easy.